**Correct URL for a thread's stream**

*Requesting `/threads/{thread_id}/events/stream` under my Claude Managed Agents session gives a 404. Why?*

That endpoint doesn't exist. The `/events/stream` suffix is available only at the session level, and a thread stream's path ends in `/threads/{thread_id}/stream`, with no `events` segment. The two endpoints in the Managed Agents beta are:

```text
GET /v1/sessions/{session_id}/events/stream
GET /v1/sessions/{session_id}/threads/{thread_id}/stream
```

If the corrected path still returns 404, check both IDs, and confirm that the request carries the managed-agents beta header (`managed-agents-2026-04-01`). The thread endpoints are beta-gated and don't exist without such a header.